A `caller` field that names a `code_execution` block changes how to read a client `tool_use` block in a Claude API response. The missing server result then reflects code that is mid-run and waiting, not a tool yet to start. Returning `tool_result` blocks, and passing back the `id` found in the response's `container` field, lets that code proceed. Several such rounds may pass before it finishes and its own result block appears. This pattern is called programmatic tool calling.